**Questions and answers: the Zoom plugin's classic scopes reference**

**What is `classic-scopes.md`?**
It is a reference file belonging to the OAuth skill of the Zoom plugin for Claude. The plugin lives at `partner-built/zoom-plugin` in Anthropic's knowledge-work-plugins GitHub repository. The file lists Zoom's classic OAuth scopes, describes each one and names the APIs associated with them.

**Where does the list come from?**
The top of the file points to Zoom's developer documentation at https://developers.zoom.us/docs/integrations/oauth-scopes/.

**Does every scope come with an API list?**
No. The four QualityManagement scopes have a description and no associated APIs. `qm_evaluations:read` and `qm_evaluations:read:admin` read evaluations, and `qm_interactions:read` and `qm_interactions:read:admin` view interactions.

**Which scope shows report data for sub accounts?**
That is `report:master`, which views sub accounts' report data and has 22 associated APIs.

**What meeting and webinar reports does `report:master` list?**
For meetings it lists Get meeting reports together with detail, participant, poll, Q&A, survey and activities reports. For webinars it lists detail, participant, poll and Q&A reports. It also has Get history meeting and webinar list and Get upcoming events reports.

**What other reports fall under `report:master`?**
The remaining APIs are Get daily usage report, Get cloud recording usage report, Get telephone reports, Get billing reports, Get billing invoice reports, Get operation logs report, Get remote support report, Get sign In / sign out activity report, and Get active or inactive host reports.